**Q: Couldn't people already ask a chatbot to write n8n workflows? I'm curious what was wrong with doing it that way.**

Many did. Before n8n built its Claude-powered AI Workflow Builder, a common setup was two tabs: n8n in one and a chat-based LLM in the other. Users described an automation, copied the suggested workflow into n8n, hit an error and repeated the cycle. The method worked, but the external model lacked context about what was happening inside the tool. The AI Workflow Builder brings that conversation into the product, where it has context about the user's workflow. The Claude customer case study on n8n says this makes errors more diagnosable and suggestions more relevant.